A video editor at a training company uploads a clip to the internal transcription page, waits, and gets `504 Gateway time-out`. The developer she calls finds the backend healthy.

The page uses Zoom Scribe fast mode, which transcribes synchronously. The Scribe troubleshooting guide ("Common Drift and Breaks") in the partner-built Zoom plugin of anthropics/knowledge-work-plugins says the request likely reached the backend, but synchronous processing took too long for the edge/proxy path. Public HTTPS can time out even when the request path is valid and the backend is healthy.

The guide reports these observed hosted sample timings:

- A ~17.2 MB MP4 took about 26s.
- A ~38.6 MB MP4 took about 26-37s.
- A ~59.2 MB MP4 completed on the backend in about 32-34s, but some browser requests still timed out first.

The developer checks whether the backend finished the editor's file before assuming transcription failed.